**An agent and its subagent both call the tickets server**

Take an agent whose subagent also reads from `https://mcp.example.com/tickets` with the scope `tickets:read`. Both IDs have to be admitted by the authorization server, specifically for that URL's server and that scope. Before that request, the developer lists the server in the agent's own definition, copying the URL exactly, including the toolset and omitting `auth`. Declaring it on a session is the wrong place. These rules apply when self-hosted Claude Managed Agents obtains the agent's OAuth token through workload authorization grants (beta).